A freelance developer is writing the code that parses the list of things attached to a client's agent session. He needs to know the shape of the reply before he defines his types, and he wonders whether he must sort the entries himself by creation time.

The response of List Session Resources (`GET /v1/sessions/{session_id}/resources`), a beta Managed Agents endpoint of the Claude API, has two top-level fields. The first, `data`, is an array of `BetaManagedAgentsSessionResource` objects, and it arrives ordered by `created_at`. The second, `next_page`, is optional and holds either a string or null. It is an opaque cursor for the following page, and it is null when no results remain.

His types therefore need an array field plus a nullable, optional string, and the entries are already ordered by creation time.